"Most of the time it starts right away, but now and then I wait for minutes." Hana, a site reliability engineer, keeps hearing this from data scientists who launch Claude Code cloud sessions on in-house hardware, and averages hide those slow starts.

In a Claude Code self-hosted environment (public beta on Team and Enterprise plans) with on-demand runners, where the orchestrator starts runners as sessions queue, the alert `ClaudeOrchestratorQueueWaitHigh` watches the slow tail. It fires when more than 1% of queue waits in the last 10 minutes exceeded 160 seconds and that condition holds for 5 minutes:

```yaml
groups:
  - name: claude-code-self-hosted-on-demand-capacity
    rules:
      - alert: ClaudeOrchestratorQueueWaitHigh
        expr: |
          histogram_quantile(0.99, sum by (namespace, le) (
            rate(claude_code_self_hosted_orchestrator_session_queue_wait_seconds_bucket[10m])
          )) > 160
        for: 5m
        labels: {severity: warning}
```

The severity is `warning`. The rule applies to on-demand runners only, and Hana can load it without editing any namespace.